No direct access to live orders is a condition to keep in mind when using Claude for WooCommerce support through Chatway. The plugin concerned operates on Chatway conversations instead, even when the task involves order questions, checkout issues or payment failures. This limit belongs to WooCommerce Customer Support by Chatway, a plugin found in the Claude marketplace on claude.com.